A florist in a small town wants ads for her shop, but she dreads seeing her name under lines about "premium floral solutions." The people who will scroll past those ads also stand behind her in the grocery line.

Anthropic's Small Business plugin, published in the anthropics/knowledge-work-plugins GitHub repository, includes a skill called ad-manager. Its reference file `reference/ad_copy.md` covers two jobs: writing ads that sound like the business owner, and handing visuals off to Canva. Before any copy is drafted, it tells Claude to read the shared voice profile, the record of how the owner talks and writes. The reason it gives is that ads carry the owner's name and the owner's neighbors see them. The reference takes a firm position: in a local market, generic ad-speak is worse than running no ad at all.